**Approval went through, then the code exchange failed**

*Our logs show a customer approving fine and coming back with a code, and then the token endpoint answered `user_profile_already_linked`. I thought that error only came in the redirect. Is this a bug?*

It's expected in Claude Platform OAuth linked billing (beta). This error has two delivery points. When the person returns to your app, the redirect URI can carry `error=user_profile_already_linked` along with your `state` value. If the conflicting connection (the record tying a Claude organization to one of your user profiles) was made after the approval, the code exchange returns the error instead, which matches your logs. Handle it in both places. Nothing warns you sooner, since the pushed authorization request succeeds regardless.